**Once an Agent Skill passes its evals and ships, we're done with it unless someone edits it, right?**

Not quite. Workflows and models evolve, so an Agent Skill can drift or regress after deployment. Monitoring has three parts:

- Track usage patterns. The Skills API doesn't currently offer usage analytics, so use application-level logging of which Skills are included in requests.
- Gather feedback from the people who use the Skill.
- Rerun the evaluations periodically to detect drift or regressions.

What you find feeds the last lifecycle step, where you either update the Skill or deprecate it.